**Letting an agent read memories without writing them back**

Suppose an agent in a Claude Managed Agents self-hosted sandbox should consult a memory store but never alter what the store holds. You want the file-changing tools `write` and `edit` to reject changes in the store's local directory, and you want your worker (the process that syncs stores on your host) to send nothing from that directory to the store. Both behaviors come from attaching the store with `access: "read_only"`. Memory stores in self-hosted sandboxes are a beta feature.